**`/effort` with no arguments**

`/effort` is the Claude Code command for tuning speed versus intelligence. In Claude Code 2.1.111, released April 16, 2026, calling it with no arguments began opening an interactive slider. The arrow keys moved between effort levels on the slider, and pressing Enter confirmed the chosen level. The same release added the `xhigh` level for Claude Opus 4.7, which `/effort` could select.

```
/effort
```